**How to attach a Claude Tag Bundle to one Slack channel with curl**

These steps use Attach Bundle, a beta endpoint of the Claude API under the organization's Claude Tag resources.

1. Confirm that the channel is set up. The endpoint requires a channel or workspace that has been set up already, and attaching a Bundle never sets a channel up.
2. Put the Bundle's identifier, which starts with `capp_`, in `BUNDLE_ID`. It fills `{bundle_id}` in `POST /v1/organizations/claude_tag/bundles/{bundle_id}/targets`.
3. Find the channel object's `id`. It starts with `slch_` and is 8 to 64 characters long. Slack's own `channel_id` is a different value and does not belong in this request.
4. Send the request, with `type` and `slack_channel_id` at the top level of the JSON body.

```bash
curl https://api.anthropic.com/v1/organizations/claude_tag/bundles/$BUNDLE_ID/targets \
    -H 'Content-Type: application/json' \
    -H 'anthropic-version: 2026-10-21' \
    -H 'anthropic-beta: experimental-claude-tag-2026-10-21' \
    -H "Authorization: Bearer $ANTHROPIC_API_KEY" \
    -d '{
          "slack_channel_id": "slch_01SvpyRQK3nN6eH9uhRA7n1q",
          "type": "slack_channel"
        }'
```

The API key travels in the `Authorization: Bearer` header. The `anthropic-version` and `anthropic-beta` headers are listed as optional for this endpoint; the request above sends `2026-10-21` and `experimental-claude-tag-2026-10-21`.

5. Read the 200 response, which is the Bundle Target, the record of this Bundle being attached to this channel. With placeholder values, it has this shape:

```json
{
  "id": "id",
  "created_at": "2019-12-27T18:11:19.117Z",
  "slack_channel_id": "slack_channel_id",
  "type": "slack_channel"
}
```

Here `created_at` is the time the Bundle was attached, and `slack_channel_id` again holds the `slch_` identifier. Had the target been a workspace, `type` would be `"slack_workspace"` and the object would carry `slack_workspace_id`, starting with `slws_`, instead.